**Q: I assumed Bristol Myers Squibb only started working with Claude in 2026, when it made its company-wide platform choice. Is that right?**

No, the relationship is older than that. Bristol Myers Squibb (BMS) began using Claude in 2023. Anthropic's customer case study on BMS gives two reasons the pharmaceutical company selected Anthropic's models at that point: their large context windows, meaning the amount of text a model can take in at once, and their high-quality reasoning. The May 2026 event was a separate, later decision, in which BMS selected Claude Enterprise as its company-wide AI platform.